Suppose scanned forms reach your service from a system you have no ability to change, and they go to the Claude API at whatever size they arrive. Bounding boxes for the form fields can still be lined up afterward. Claude answers in pixels of the image it processed, which is the resized version, so the job is to recover that version's dimensions and convert each returned point to normalized coordinates or to a position on the original scan. The Python helper `resized_size` recovers them, provided you know the uploaded pixel size and pass your model's tier limits (standard tier by default, `2576` and `4784` for high resolution).

```python
import math


def count_image_tokens(width: int, height: int) -> int:
    return math.ceil(width / 28) * math.ceil(height / 28)


def resized_size(
    width: int,
    height: int,
    max_edge: int = 1568,
    max_tokens: int = 1568,
) -> tuple[int, int]:
    def fits(w: int, h: int) -> bool:
        return (
            math.ceil(w / 28) * 28 <= max_edge
            and math.ceil(h / 28) * 28 <= max_edge
            and count_image_tokens(w, h) <= max_tokens
        )

    if fits(width, height):
        return (width, height)
    if height > width:
        resized_h, resized_w = resized_size(height, width, max_edge, max_tokens)
        return (resized_w, resized_h)

    aspect_ratio = width / height
    lo, hi = 1, width
    while lo + 1 < hi:
        mid = (lo + hi) // 2
        if fits(mid, max(round(mid / aspect_ratio), 1)):
            lo = mid
        else:
            hi = mid
    return (lo, max(round(lo / aspect_ratio), 1))


print(resized_size(1075, 1520))  # (924, 1307)
```